`session.status_run_started` is the webhook event that lets a Claude Managed Agents self-hosted sandbox run without an always-on worker. A self-hosted sandbox is an environment with `config.type: "self_hosted"`, where tools execute on your infrastructure while Anthropic runs the agent loop. You register a webhook for this event and verify each delivery. You then use the SDK's work poller to drain the environment's work queue and pass every item it claims to `handle_item()`, which services one already-claimed item. This arrangement takes the place of the continuous `EnvironmentWorker.run()` loop.